**When an install can't find the plugin in the named marketplace**

Claude Code looks up a plugin's name in the local copy of a marketplace, the catalog it installs from. An install through `claude plugin install <name>@<marketplace>` or `/plugin install <name>@<marketplace>` fails if the name isn't in that copy, and it can fail if the marketplace was never added. For the second cause, do what the message says when it mentions this; when it doesn't, add the marketplace if `claude plugin marketplace update <marketplace>` answers `Marketplace '<marketplace>' not found`. The install error reads `Plugin "<name>" not found in marketplace "<marketplace>"`.